**We already have a monitoring stack that sends webhooks. I believe that can start an autonomous Claude run without a scheduled job. Is that so, and what else do we need?**

That works. In the "closing the loop" play of Anthropic's AI-native SDLC playbook (August 2026), the trigger can be a webhook from the existing monitoring stack, a scheduled workflow in GitHub or GitLab, or a cron job inside the network. Claude runs stateless, either as a non-interactive step on a CI runner or as an Agent SDK service in a sandboxed container. The prerequisites are intent.md (the structured output that restarts the loop), Claude-accelerated PR reviews, hooks as an action boundary, and a CI/CD rollback path. You also need a metrics store the detection script can query (Prometheus, the CI system's API, or equivalents) and read access to the repository.